**Targeting one command, file, or domain with a Claude Code rule**

Fine-grained control in Claude Code means a permission rule that applies to a particular use of a tool rather than all uses. Fetches to example.com are matched by `WebFetch(domain:example.com)`, a read of the current directory's `.env` file by `Read(./.env)`, and exactly the command `npm run build` by `Bash(npm run build)`. The parenthesized text after each tool name is called a specifier.